Free users of a screenwriting feedback app get one Claude model and paying users get another. Noor wants both tiers to pass a declined script excerpt to a backup, and she needs to know which model names she can build on.

Retrying a refused request on another model, part of Claude Platform's refusals and fallback feature, starts from a response with `stop_reason: "refusal"` and resends the request from the app's own code. Twelve models are supported:

- Fable: `claude-fable-5-2`, `claude-fable-5-1`, `claude-fable-5`
- Mythos: `claude-mythos-5-2`, `claude-mythos-5-1`, `claude-mythos-5`
- Opus: `claude-opus-5-6`, `claude-opus-5-5`, `claude-opus-5`
- Sonnet: `claude-sonnet-5-6`, `claude-sonnet-5-5`
- Haiku: `claude-haiku-5-5`

Her free tier on `claude-haiku-5-5` and her paid tier on `claude-opus-5-6` both appear. For the free tier a hand-written retry is the route, because Claude Haiku 5.5 has no server-side fallback. Whichever backup she picks validates the request as usual, so its settings must fit that model.